`client.beta.organization.users.list()` lists the members of a Claude Console organization through the Admin API in the Anthropic Python SDK (`anthropic>=1.1.0`), and its `email` filter finds one person. Someone who has been invited shows up only after accepting. While the invite is pending, no user exists to promote or to add to a workspace.

```python
INVITE_EMAIL = os.getenv("INVITE_EMAIL")
teammate = next(iter(client.beta.organization.users.list(email=INVITE_EMAIL)), None)
if teammate is None:
    print(f"{INVITE_EMAIL} hasn't accepted yet, nothing to promote")
```